`claude-sonnet-4-5-20250929` is the model ID that identifies Claude Sonnet 4.5 on the Claude API. Anthropic named this ID in its deprecation notice of September 30, 2026, and said that the model retires on November 30, 2026. According to that notice, an application that still calls the model needs to change before the retirement date in order to keep working.

```
claude-sonnet-4-5-20250929
```